What level of access does Claude get to Xero, and what happens to the data it pulls in? The Claude marketplace listing for the Xero plugin answers both questions. Access is read-only. As for the data, the listing states two limits: whatever is retrieved serves only to answer the user's questions, and none of it is stored from one session to the next.